To make a Databricks server available to a Claude organization, an organization owner needs the integration URL for the Databricks workspace and a name for the integration. Both are entered while adding a custom connector, with "Web" as the choice if Claude offers "Web" and "Desktop", and any remaining prompts complete the process. The flow starts from the "Add" or "Add connector" button under Organization settings > Connectors. It depends on a Databricks workspace admin having first enabled Managed MCP Servers and, where the workspace restricts incoming IP addresses, allowed Claude's.